Inside the test folder of a city transit trip-planning bot lives a tidy twenty-line function that sends a rider's question to the Claude API. A developer wrote it by copying the important-looking parts of the live service, and the eval has used it ever since.

The scores describe that function, not the bot. A re-implemented call silently measures a different setup from the one that ships: wherever the copy departs from the live code in system prompt, tool definitions, model version, sampling parameters or scaffolding, the eval keeps producing numbers without any warning.

The eval runner, the code that feeds each case in and collects the output, must call the app's real entry point. For this bot, that means deleting the copy and passing each test question to the same function that handles riders in production.